**Honest question: when one of my tools fails, who is the error text even for? I've been returning "failed" because I figured only my logs care.**

Claude reads it. In Claude API tool use, the reason to return an informative error message is that Claude can then adapt. "Failed" gives it nothing to act on, while a message that names the problem gives it something to correct. Suppose a `get_weather` tool receives a location your backend can't resolve. Compare these two messages:

```text
failed
```

```text
No match for location "Springfield". Provide a city and state, e.g., San Francisco, CA.
```

The second tells Claude what went wrong and what a valid input looks like. Handle the failure gracefully in your code, then send that kind of explanation back to Claude.